# Worked example: a budgeted refunds-API session with an advisor

This Python example uses Claude Managed Agents (beta) to design a refunds API. `claude-sonnet-5-5` does the work, and `claude-opus-5-5` serves as its advisor, a stronger model that it can consult mid-turn.

```python
import anthropic

client = anthropic.Anthropic()
BETAS = ["managed-agents-2026-04-01"]
SYSTEM = "Design HTTP APIs. Consult the advisor tool before decisions that are expensive to reverse."

designer = client.beta.agents.create(
    name="api_designer",
    model={"id": "claude-sonnet-5-5"},
    system=SYSTEM,
    tools=[{"type": "agent_toolset_20260401"}],
    multiagent={
        "type": "coordinator",
        "agents": [{"type": "advisor", "model": "claude-opus-5-5"}],
    },
    betas=BETAS,
)
env = client.beta.environments.create(
    name="advisor-demo",
    config={"type": "anthropic_cloud", "networking": {"type": "unrestricted"}},
    betas=BETAS,
)
session = client.beta.sessions.create(
    agent=designer.id,
    environment_id=env.id,
    budget={"type": "limit", "max_list_cost": {"currency": "USD", "amount": "500"}},
    initial_events=[{
        "type": "user.message",
        "content": [{"type": "text", "text": "Design a refunds resource: create, retrieve, list."}],
    }],
    betas=BETAS,
)
```

The budget amount is in cents, so the ceiling is $5. It matters because advisor tokens are charged in addition to the working model's, a single consultation has no cap of its own, and only the consulting turn bounds that spend. An agent that escalates too often pauses at the ceiling.

Next, record each consultation from the event stream:

```python
advisor_threads = []
with client.beta.sessions.events.stream(session.id, betas=BETAS) as stream:
    for ev in stream:
        if ev.type == "session.thread_created" and ev.agent_name == "anthropic.advisor":
            advisor_threads.append(ev.session_thread_id)
        elif (ev.type == "agent.thread_message_received"
              and ev.from_agent_name == "anthropic.advisor"):
            print("advice delivered")
        elif ev.type == "session.status_idle":
            break
```

The first branch marks a new consultation, and the second fires when the advice arrives in `ev.content`. The list gains one ID per consultation, because each one runs on a fresh, short-lived platform thread that ends itself after delivering. Each such thread has its own token usage, which is what lets you price a consultation exactly. While the advisor works, the consulting thread keeps its `running` status.